**Q: When the session has no connector for a product, how does the build-connector skill in the Small Business plugin check whether anyone has published a server for it?**

It has Claude search the MCP Registry. This secondary step in the skill's `discovery.md` runs after `ToolSearch` comes up empty. Claude first checks `ToolSearch` for a `SearchMcpRegistry` tool, which some hosts expose natively, and calls it with the product name if it's available. Otherwise Claude calls `WebFetch` on this URL:

```
https://registry.modelcontextprotocol.io/v0.1/servers?search=<exact product name>
```

The file in Anthropic's plugin describes that endpoint as a public, no-auth API with the same underlying data, so either route draws on the same information about MCP servers in the open ecosystem.